Requests and responses cross the Anthropic SDK's interceptors in opposite directions: an outgoing request meets them from first to last, and the response comes back from last to first. This nesting is how SDK middleware is ordered. Each middleware wraps the one registered after it, so whichever you register first becomes the outermost layer, starting before all the others and finishing after them. Registration order is what you control, for example with `option.WithMiddleware(first, second)` in Go or `.addInterceptor(first).addInterceptor(second)` in Java.